# Decision guide: what members may add to Claude Desktop in Claude for Government

Four settings under Config > Integrations decide whether members can bring their own extensions into Claude Desktop. Their defaults differ, so start by noting which need action.

| Setting | Added in release | Default |
|---|---|---|
| Let members add plugin marketplaces | 2026.09.10.1 | Off |
| Let members add their own plugins | 2026.09.10.1 | Off |
| Let members create skills | 2026.09.15.1 | On |
| Let members add their own connectors | 2026.09.22.1 | Off |

**Members should add connectors themselves.** Turn on **Let members add their own connectors**. It was introduced at the tenant, organization, and group levels, so it can be set for one group as well as more broadly.

**Members should add plugins or plugin marketplaces.** These are two separate settings, both offered at the tenant, organization, and group levels. While they are off, members on Claude Desktop 1.37937.0 or later cannot add marketplaces or their own plugins. Leaving them off does not disable earlier additions: marketplaces and plugins that members already added keep working.

**Members should not author skills.** This is the one setting that has to be switched off. With "Let members create skills" off, members can neither create nor upload skills of their own in Claude Desktop.

**A plugin upload asks for an extra confirmation.** Release 2026.09.11.1 changed plugin uploads to ask for the Runs code confirmation whenever the plugin's `settings.json` sets anything besides its default agent or a `$schema` reference. A status line is one such setting, so a plugin that defines one triggers the prompt.